Register, check, and attach are the operations that the Admin API offers for an Amazon S3 bucket used as customer-owned storage in Enterprise Frontier Safeguards (beta). While doing so you will work with a resource called External Storage. An External Storage is the record that Anthropic holds about your bucket and is a different thing from the bucket. The bucket stays in your own cloud account, where it keeps a workspace's Sealed Safety Data.